**When Claude can still modify an `ro` folder over SSH in Claude Desktop**

Whether Claude's file tools are kept from modifying a folder marked `ro` during an SSH session depends on the Claude Desktop release and on the host. Version 2.31226.0, dated 2026-10-08, brought SSH sessions in line with local Code sessions and blocked those modifications. A Windows host does not get this enforcement. Neither does a host carrying its own Claude Code managed settings, except when they set `parentSettingsBehavior` to `merge`. The managed configuration key behind this behavior is `allowedWorkspaceFolders`.